**A marketplace plugin entry when the plugin has no `plugin.json`**

In Claude Code, a plugin entry is one object in the `plugins` array of `marketplace.json`, the file that defines a plugin marketplace. If the fetched plugin contains no `.claude-plugin/plugin.json`, the entry itself becomes the plugin's manifest. This holds whether `strict` is `true` or `false`. In that case, fields written on the entry such as `mcpServers`, `lspServers`, `userConfig`, and `channels` apply to the plugin.